# `thinking-binding-controls-2026-08-01` and the beta Messages method

`thinking-binding-controls-2026-08-01` is the beta that `thinking.block_binding.prefix_mismatch_behavior` relies on. That field, set to `"drop_block"`, lets the Claude API drop thinking blocks that fail the preserved-thinking prefix check. Over HTTP the beta travels as a header:

```text
anthropic-beta: thinking-binding-controls-2026-08-01
```

In an SDK, call the beta Messages method and pass the same beta name. Should the error go on asking for the header afterward, the header never arrived at the API.